**Telling similar tool names apart in the Drafts MCP server**

The Drafts MCP server (MCP stands for Model Context Protocol) lets an AI assistant programmatically manage drafts, workspaces and tags in the Drafts app for macOS, and also run the app's actions. Several of its tool names differ by only a letter or a word, so this comparison sets them side by side.

| Close names | How they differ |
|---|---|
| `drafts_get_draft` and `drafts_get_drafts` | Both are retrieval tools. The first is singular and the second is plural. |
| `drafts_get_current` and `drafts_get_current_workspace` | The first belongs with the draft retrieval tools, and the second is a workspace tool. |
| `drafts_get_drafts` and `drafts_get_workspace_drafts` | The second adds `workspace` and is grouped with the workspace tools. |
| `drafts_list_workspaces` and `drafts_list_tags` | They share the verb `list`, but one covers workspaces and the other covers tags. |
| `drafts_get_tag` and `drafts_add_tags` | Both are tag tools. The `get` tool uses the singular `tag`, and the `add` tool uses the plural `tags`. |
| `drafts_create_draft` and `drafts_update_draft` | One is for creating a draft, and the other is for updating one. |

Six more tools have just one word after the `drafts_` prefix. Two of them, `drafts_search` and `drafts_open`, are for searching and opening drafts. The other four are `drafts_flag`, `drafts_archive`, `drafts_inbox` and `drafts_trash`. None of these six ends in `_draft` or `_drafts`, which sets them apart from names such as `drafts_create_draft`.